# Values you set and values you read: `anthropic_workspace_service_account`

The schema of `anthropic_workspace_service_account`, the resource in the public beta Anthropic Terraform provider that places a service account in a workspace, has six fields. They divide evenly into three required arguments that a configuration must supply and three read-only attributes that it can only read.

| Field | Kind | Type | Meaning |
|---|---|---|---|
| `service_account_id` | Required | String | Tagged ID of the service account to add |
| `workspace_id` | Required | String | ID of the workspace |
| `workspace_role` | Required | String | Role for the account in that workspace |
| `created_by_actor_id` | Read-only | String | Tagged ID of the actor who created the membership |
| `id` | Read-only | String | Tagged service account ID |
| `implicit` | Read-only | Boolean | Whether this is the implicit default-workspace membership |

Among the required arguments, two carry a warning. Neither `service_account_id` nor `workspace_id` can be updated in place. If either value is edited, Terraform replaces the resource, which means that it destroys the resource and creates it again.

On the read-only side, `implicit` is the only Boolean in the schema, and the other two attributes are Strings that hold tagged IDs. They answer different questions. The `id` attribute names the service account that the membership is for, while `created_by_actor_id` names whoever created the membership. That creator's ID takes one of two forms, `user_...` or `svac_...`, so a value beginning with `svac_` can appear in `created_by_actor_id` as well as in `service_account_id`.